A theater's box-office assistant reads its options from a config file and always includes the randomness field, filled with the default when nobody changed it. Requests to Claude Sonnet 5 succeed. The same code pointed at Claude Opus 4.7 gets a 400.

The two model groups apply different rules on Claude API version `2023-06-01`. Claude Opus 4.7 and later refuse any request that carries `temperature`, `top_p` or `top_k`, and the default value is no exception. Claude Sonnet 5.6, Sonnet 5.5, Sonnet 5 and Haiku 5.5 reject these parameters only when the value differs from the default, which is why the Sonnet 5 calls went through.

Leave the field out of the request entirely. That also prepares the assistant for API version `2026-10-21`, which rejects all three parameters on every model.